A nightly test for a museum audio-guide generator checks one thing: did Claude answer? It passes for months, yet it proves nothing about whether a museum client's requests get the protection that the client signed up for.

That protection is Enterprise Frontier Safeguards (EFS), which keeps retained prompts and responses in storage that the customer controls. On Amazon Bedrock, each EFS end customer has their own Bedrock project, linked to a user profile that identifies them to Anthropic. Every EFS request has to name both.

The two omissions behave differently. Drop the user profile, or send one that isn't linked to the project, and the request fails with a 400 error. Drop the project, and the request can be served without EFS and with no error at all. A useful test therefore inspects the outgoing request for both IDs, because a successful response alone can't reveal a missing project.